# The shape of "Claude with Google Cloud's Vertex AI"

"Claude with Google Cloud's Vertex AI" is a course on Claude Academy that teaches how to use Claude through Vertex AI on Google Cloud. It consists of eight topic modules and a closing assessment, in this sequence:

1. Accessing Claude with the API
2. Prompt evaluation
3. Prompt engineering techniques
4. Tool use with Claude
5. Retrieval Augmented Generation
6. Features of Claude
7. Model Context Protocol
8. Agents and workflows
9. Final assessment

The opening module, "Accessing Claude with the API", begins with a lesson on accessing the API, continues to Vertex AI setup and then to making a request. Its later lessons deal with multi-turn conversations, system prompts, temperature, response streaming, controlling model output and structured data.

At the other end of the course, "Agents and workflows" is the last topic module. It has a lesson for each of three workflow types: parallelization, chaining and routing. After those come lessons on agents and tools, on environment inspection, and on the comparison of workflows with agents.

Nine quizzes are spread across the course. Each of the eight topic modules ends with its own quiz, and the ninth is the final assessment quiz, which directly follows the quiz on agents and workflows. Claude Academy lists the final assessment quiz at 20 minutes, and the completion badge is the item that comes after it.